Decoding is likely sufficient for word recognition among below-level students in grades 6 through 12, so semantics and syntax get scaffolded first when no formative data says otherwise. The expected gaps are in vocabulary and background knowledge, and the most common bottleneck is academic vocabulary in the Tier 2 and Tier 3 word categories. This is the default profile shared by the 6–8 and 9–12 grade bands under rule R8 of the ELA reference that guides Claude in Anthropic's `k12-lesson-differentiation` skill.